# Handoff note: finishing the new Docker Compose install

Hi Noor,

Here is where I left our MCP tunnel in Claude Enterprise. The tunnel already existed and already had a working install. Today I brought up another install of it on a new Linux host with Docker Compose. The stack is running, but I haven't tested it yet.

**What's left to do**

1. Ask a member who is signed in to one of the tunnel's custom connectors in claude.ai to have Claude use one of its tools.
2. On the new host, run the following command no later than 2 minutes after the call, since `--since 2m` shows nothing older than that.

   ```bash
   docker compose logs --since 2m mcp-proxy | grep "request completed"
   ```

3. Pick out the line whose `request_host` is the connector's hostname and read its `status`.

**When you can call it done**

Because this is another install of an existing tunnel, the result has to appear in this install's log of `mcp-proxy`, the stack's proxy. A success in the older install's log doesn't cover the new one. Have the member repeat the tool call until the new host shows `request completed` with status `200` or `202`. If the call shows up here with a different status, find where the request failed before you sign off.

**What to leave alone**

Our ticket template ends with a cleanup item for removing the tunnel. Skip it. A tunnel should be removed only when it isn't needed anymore, and our teams still use the connectors on this one. Passing the test isn't a reason to remove it.

Thanks,
Dani